**Glossary: thinking terms in the Anthropic C# SDK**

**Thinking.** Reasoning that Claude produces before its answer. A C# request configures it through the `Thinking` property of `MessageCreateParams`.

**Adaptive thinking.** The mode in which Claude decides dynamically when to think and how much. Its class is `ThinkingConfigAdaptive`, and it is the recommended mode for Claude 4.6+ models.

**Thinking budget.** A token allowance for reasoning, written `new ThinkingConfigEnabled { BudgetTokens = N }`. This is how models older than the 4.6 generation enable thinking. N must be at least 1024 and smaller than `MaxTokens`.

**Always-on thinking.** The behavior of Claude Opus 5.6, Claude Sonnet 5.6 and Claude Opus 5.5. These three models think whether or not the request mentions it, so omitting `Thinking` and sending `ThinkingConfigAdaptive` produce the same mode.

**`ThinkingConfigDisabled`.** The variant that asks for no thinking. Claude Opus 5.6, Claude Sonnet 5.6 and Claude Opus 5.5 answer it with a 400 at every effort level, and they give the same 400 to a thinking budget.

**Effort.** The setting `OutputConfig.Effort`. On Claude Opus 5.6, Claude Sonnet 5.6 and Claude Opus 5.5 it is the way to control how deeply the model thinks, and it defaults to `medium`.

**Display.** The option on `ThinkingConfigAdaptive` that decides whether thinking text is returned. Fable 5/5.1/5.2, Mythos 5/5.1/5.2, Opus 4.7+ and Sonnet 5+ default to omitted, which leaves the thinking text empty. A request opts in to a summary like this:

```csharp
Thinking = new ThinkingConfigAdaptive { Display = Display.Summarized },
```

On Claude Opus 5.6 this line is not needed to make the model think. Its purpose there is to make the thinking readable.